# Worked example: piloting Claude for Microsoft 365 for one administrator

Dana is a Microsoft 365 administrator at an agency with early access to Claude for Microsoft 365 in Claude for Government. The add-in opens Claude in a pane in Excel, Word, and PowerPoint. She has saved its manifest, `manifest-fedstart.xml`, the XML file that tells Office where to load the add-in from, and she has a Claude for Government account.

**Deploying.** Dana signs in to the Microsoft 365 admin center for her cloud with an account that can deploy add-ins. She selects **Show all**, **Settings > Add-ins**, **Deploy Add-in**, and **Next**. Under **Deploy a custom add-in** she selects **Upload custom apps** and uploads the manifest from her device.

**Choosing the audience.** The **Configure add-in** page lists **Everyone**, **Specific users/groups**, and **Just me**. Dana picks **Just me** so that she can test on a representative device ahead of a wider rollout, then selects **Deploy**.

**Signing in.** Once the **Claude** button appears in Word, she opens the pane and selects **Log in**. In her browser she enters her agency email address, passes through the agency's identity provider, and acknowledges the U.S. Government system-use notification. The browser's code is identical to the pane's, so she selects **Approve**.

**Returning to Word.** The pane says **You're signed in**, and she selects **Continue**. Because Dana has never signed in before, a short welcome and a notice to acknowledge precede the chat box.

**Confirming.** The check is to sign in as an assigned user, ask Claude about the open file, and see it answer. Dana is the assigned user, so she asks what her document covers and gets a reply.